# Questions and answers: starting Claude Code for different kinds of runs

**My script calls `claude -p` many times. Can startup be quicker?**

Add `--bare`, the minimal mode built for scripted calls:

```bash
claude --bare -p "query"
```

It saves time by not auto-discovering CLAUDE.md, auto memory, MCP servers, subagents, custom commands, skills or your hooks. A script that depends on any of those being found automatically should not use it.

**What can Claude still do in bare mode?**

Bash, file read and file edit tools remain available. Skills also load from any directory passed with `--add-dir`. The flag sets `CLAUDE_CODE_SIMPLE`.

**Does `--bg` always start a Claude conversation?**

No. By itself, `--bg` starts the session as a background agent and returns right away. Adding `--exec` makes it run a shell command as a background job in place of a Claude session, and adding `--agent` makes it run a particular subagent. `--bg` doesn't combine with `-p`.

**Can I have `bypassPermissions` within reach in an interactive session without starting in it?**

Yes. `bypassPermissions` is the permission mode that skips prompts, and this command puts it in the `Shift+Tab` mode cycle while starting in `default`:

```bash
claude --permission-mode default --allow-dangerously-skip-permissions
```

**Is that harmless as long as I never select the mode?**

It affects plan mode. For as long as `bypassPermissions` sits in the cycle of an interactive terminal session, most of the edits and commands Claude attempts in plan mode can go through unprompted, ahead of your approval of the plan.